**`/<plugin>:<skill>` works, but Claude never uses the skill unprompted**

The `/<plugin>:<skill>` command runs a Claude Code plugin skill when a person types it. If that command works but Claude never invokes the skill in response to a plain request, check three causes in this order:

1. The skill sets `disable-model-invocation: true`.
2. The skill's description doesn't match how people ask.
3. The description is truncated, which happens when many skills are installed and Claude Code shortens descriptions to fit the listing's character budget.